**Planning a session's memory before it starts**

A support agent might need a store of product conventions, a store for the current customer, and a store for its team's notes. In Claude Managed Agents, that list has to be settled up front, because a running session cannot pick up another memory store or let go of one it has. The set is fixed by the session-creation request, where each store appears as an entry in `resources`. There is room for 8 stores and no more. Developers used to file resources should expect this difference, since the creation-only restriction applies to memory stores, a beta feature for persisting text across sessions.